**Tool reference for the view-pdf skill**

In the pdf-viewer plugin of Anthropic's anthropics/knowledge-work-plugins repository, the view-pdf skill works through three tools of a local PDF server.

| Tool | Role |
|---|---|
| `list_pdfs` | It lists available local PDFs and allowed local directories, with no arguments. |
| `display_pdf` | It opens a PDF in the interactive viewer. |
| `interact` | It performs all follow-up actions after `display_pdf`. |

`display_pdf` accepts `url`, which is a local file path or an HTTPS URL, and an optional `page` for the initial page, which defaults to 1. Setting `elicit_form_inputs` to `true` prompts the user to fill form fields before the document is displayed. The tool returns a `viewUUID` that identifies the viewer. When the PDF has fillable fields, it also returns `formFields`, giving each field's name, type, page and bounding box, and those coordinates serve for placing signatures.

Four `interact` actions change markup:

- `add_annotations` adds markup.
- `update_annotations` modifies existing annotations and requires id and type.
- `remove_annotations` deletes annotations by an id array.
- `highlight_text` finds text automatically from a query and highlights it. The skill prefers it over manual rects for text markup.

Five actions move through the document:

- `navigate` takes a page.
- `search` takes a query.
- `find` also takes a query and is silent.
- `search_navigate` takes a matchIndex.
- `zoom` takes a scale from 0.5 to 3.0.

Forms have one action, `fill_form`, which fills named fields supplied in this shape:

```
fields: [{name, value}, ...]
```